Austin Lau's framework for choosing a Claude workspace gives each of three options its own role. Chat is for answers, brainstorming and thinking out loud: the user uploads a file, pastes some text or describes what is going on, and gets an answer. Claude Cowork is for delegating work to Claude. Claude Code is made for developers building and shipping software. Lau is growth marketing lead at Anthropic.